A game studio calls Claude over raw HTTP from a custom dialogue tool. A developer copied a hostname from one AWS tutorial and a path from another, and now cannot tell which pieces belong together.

Three routes to Claude through AWS exist, each with its own host and API surface:

| Offering | Base URL | API surface |
| --- | --- | --- |
| Claude Platform on AWS | `aws-external-anthropic.{region}.api.aws` | Claude API (`/v1/{endpoint}`) |
| Amazon Bedrock (`bedrock-mantle`) | `bedrock-mantle.{region}.api.aws` | Messages API at `/anthropic/v1/messages` |
| Amazon Bedrock (`bedrock-runtime`) | `bedrock-runtime.{region}.amazonaws.com` | Bedrock Converse / InvokeModel |

The studio signed up for Claude Platform on AWS, the offering Anthropic operates. Its tool should pair `aws-external-anthropic.{region}.api.aws` with Claude API paths of the form `/v1/{endpoint}`. The `/anthropic` prefix belongs to the `bedrock-mantle` path, and Converse and InvokeModel belong to `bedrock-runtime`.